People without an in-person seat could still follow Anthropic's 2026 developer conference, because the company said that both the livestream and the session recordings would be available to all. Viewers were invited to register for the livestream, whereas a seat in the room required an application. These terms were announced for Code with Claude on March 18, 2026.